**When a colleague can't open your new deck in Claude**

If your manager is unable to open a deck you just built in Claude, check whether you have shared it, since nobody else can open a new deck before that step. The fix has three parts: click Share, add the manager or other teammates, and give them edit access. The feature behind this is Claude Slides, which supports team sharing and editing of decks inside Claude itself.